**Opus 5.5 prompts as the baseline for Opus 5.6**

Prompts that an application already runs on Claude Opus 5.5 are the starting point for Claude Opus 5.6 on the Claude API. They carry over as they are, and an edit is warranted only when the application shows a behavior that Anthropic's Opus 5.6 prompting patterns describe, such as an agent reading more than a task needs or calling tools before stating its plan. Prompts written for a model older than Opus 5.5 take one extra step: work through the Claude Opus 5.5 prompting guidance first.